A destructive flag or script path can slip past the classifier in Claude Code's auto mode even though that classifier is meant to block destructive tool calls. This happens when the command matches the prefix of a narrow Bash or PowerShell allow rule whose author didn't foresee that argument. Such rules are resolved ahead of the classifier by default (commands carrying per-command allowed domains are the exception), so the argument is never reviewed. The setting that closes this gap is `autoMode.classifyAllShell`.